**Should old search results in a Claude conversation be cleaned up too?**

They should stay untouched. A passage may appear in a search result from an earlier turn and again in the newest one, but the earlier result is not rewritten. Before changing anything, a Claude API developer should also measure how much of the input consists of repeats, and skip the work if the share is small. These two limits define where passage deduplication applies: to the same passage printed more than once within one search result.